The Agent SDK Development Plugin (agent-sdk-dev) includes two verifier agents, `agent-sdk-verifier-py` for Python and `agent-sdk-verifier-ts` for TypeScript, which check Claude Agent SDK applications for correct setup and best practices. If one of them reports warnings, the plugin's README says to go through the specific warnings in the report and to consult the SDK documentation references supplied with it. In the README's words, "Warnings don't prevent functionality but indicate areas for improvement."